Installing, configuring, connecting and authenticating are all handled by a single skill in Axe Accessibility, Deque's plugin in the Claude marketplace. Someone might say "authenticate axe" or "connect Axe MCP", and the same skill applies to "install axe accessibility tooling", "configure the Axe MCP Server" and "set up Axe MCP". Of the plugin's four skills, the one intended for these requests is `mcp-setup`.